**Reclassification checklist**

Reclassifying an offering on Claude Platform means deciding again whether it is promptable (open-ended instructions and output) or non-promptable (one or both reliably limited). Do it before you make any of these changes:

- Add a chat box, a custom instructions field, or an API.
- Show Claude's output where you used to show only your own data.
- Let people edit or extend a result by prompting.
- Accept a new kind of content, such as links or file uploads.